**Same key header before and after `2026-10-21`**

When auditing an upgrade to Claude API version `2026-10-21` for the move from `X-Api-Key` to bearer tokens, you can set aside the Anthropic SDK clients that used a bearer token for their API key all along.

| Language | Already a bearer token |
|---|---|
| Python | `AnthropicBedrockMantle` |
| TypeScript | `@anthropic-ai/bedrock-sdk` |
| C# | `MantleAwsClientOptions` |
| Go | `bedrock.MantleClientConfig` |
| Java | `AwsBackend`, `BedrockBackend`, `BedrockMantleBackend` builders |
| PHP | `Anthropic\Bedrock\MantleClient` |
| Ruby | `Anthropic::BedrockMantleClient` |